An infrastructure engineer has been checking on a migration script from his phone all morning while the work runs on his workstation. Back at his desk, he finds a new line in the Claude Code terminal:

```text
Trusted devices now required — run /remote-control to start a new session
```

The phone link he was using is Remote Control, the Claude Code feature that connects the Claude mobile app or claude.ai/code to a local session. The message tells him that his Remote Control session began without the Trusted Devices requirement and that this requirement now applies to him.

The migration work isn't stopped by this, because his local session keeps running without Remote Control. To get phone access back, he needs a new Remote Control session, which he starts with `/remote-control`.